**Do I paste the Python code into the instruction file, or just point to it?**

*First Agent Skill here. I have a markdown file called `forms.md` and a script next to it, and I was about to copy the script's code into the markdown so Claude can use it.*

Skip the copying. An Agent Skill bundles instruction files together with optional executable scripts, and the instruction file only has to reference the script. Claude can then execute it without the code ever being loaded into the context window. A line in `forms.md` such as this is enough:

```markdown
Run `analyze_form.py` to extract fields
```

Having Claude run a script is the most common arrangement, and for most utility scripts it is also the preferred one, since execution is more reliable and more efficient.